`computer-use-2025-11-24` and `computer-use-2025-01-24` are the beta headers for the two earlier versions of Claude's computer use tool. The first goes with `computer_20251124` and the second with `computer_20250124`. Both tool versions are in beta, and the matching header is needed on every request:

```
anthropic-beta: computer-use-2025-11-24
```

SDK users call through the beta namespace and pass the value in `betas`, which appears as `Betas` in C# and Go, `.addBeta()` in Java, and `.add_beta()` in Rust.